**Q: How do I block all Opus models in Claude Desktop without rewriting our model list?**

Use `deniedModels`, which Claude Desktop v20.10192.0 (2026-12-29) added for third-party (3P) deployments. It turned off single Claude models or a whole family, such as `opus`, even when your model list had them. Every model that you didn't deny stayed available.

Its reach ended at Claude Desktop. The setting didn't cover the Microsoft 365 add-in, and it didn't cover Claude Code in a terminal. Denying `opus` this way therefore removed that family from the desktop app alone and had no effect on what people could use in those two other places.